Before letting his analysts add a new data feed to Claude, the head of research at a small advisory firm had two questions. Who supplies the numbers, and could the connection change anything rather than just fetch information?

For Lukka Prediction Markets Data MCP, the marketplace listing answers both. The supplier is Lukka, a digital-asset data company whose clients are institutions. According to the listing, the connector exposes the prediction market data that also sits behind Lukka's commercial products, so his analysts would be working with the same data Lukka uses commercially. On the second question, the listing states plainly: "Access is read-only." Through Lukka Prediction Markets Data MCP, his team could look up markets, prices, open interest and volume, and the connection is limited to reading that data.